Dana runs payroll at a furniture maker and keeps two Claude accounts: a Pro plan under her company address and a Free account under her Gmail address. A coworker tells her that IT is shutting down everyone's Claude accounts, and she wonders whether both will go.

What IT has started is domain claiming, a process that a Claude Enterprise admin initiates. Once it begins, every personal Claude account tied to the company's email domain (for example, @yourcompany.com) will close, whether it is on Free, Pro, Max, or Ultra. Dana's Pro account is on that domain, so it is included.

Her Gmail account is safe. A domain claim reaches only accounts on the organization's verified domain, meaning the work email. A separate Claude account on a personal address such as Gmail or Yahoo isn't affected.